**About to ship. Quick way in Claude Code to look over my changes and scan them for security holes?**

Two commands handle this. `/diff` shows what changed, so you can read through the modifications before they go out. `/security-review` then checks the diff for security vulnerabilities.

```
/diff
/security-review
```

Send each as its own message, since Claude Code only recognizes a command at the start of a message. Note that `/security-review` is distinct from `/code-review`: the former looks for security vulnerabilities in the diff, while the latter checks the current diff for correctness bugs. Both belong to the pre-ship stage of a Claude Code workflow.